**Q: Exact command to add DBHub to Claude Code?**

Run this in your shell to register DBHub, the Model Context Protocol (MCP) server for relational databases, as a stdio server named `db`:

```bash
claude mcp add --transport stdio db -- npx -y @bytebase/dbhub \
  --dsn "postgresql://readonly:pass@prod.db.com:5432/analytics"
```

`--transport stdio` selects the transport, `db` is the name the server gets in Claude Code, and the part after `--` runs the `@bytebase/dbhub` package with `npx`. The `--dsn` value is the connection string for your database, so swap in your own user, password, host and database name. Keep the user read-only, like `readonly` in the example, so that the queries Claude runs can't modify data.